Six weeks after an order goes out, the vendor's bill arrives, and if the order was only ever an email, no one can check its price or quantity. The reorder was calculated, drafted and sent, yet never recorded. Anthropic's Small Business plugin addresses this by running two skills in a row, with `inventory-planner` choosing what to purchase and `ap-processor` staging the cost so that reordering ends in the books. The skill that links them is `restock`.